Some parts of the Docker Compose backup-test commands for self-hosted Claude Managed Agents need editing and some must not be edited. The file names `cma_server-<old-version>.dump.age` and `cma-backup.agekey` are yours to replace with real paths. The database user and database name need no input from you, because the `postgres` container already provides them. In a fragment such as the following, that means keeping `$POSTGRES_USER` and `$POSTGRES_DB` as they appear:

```bash
docker compose exec -T postgres sh -c 'pg_restore -U "$POSTGRES_USER" -d "${POSTGRES_DB}_restored" --no-owner --exit-on-error'
```